A single Markdown file supplies both the configuration and the system prompt of the webhook-demo agent in the claude-quickstarts repository. In `agents/webhook-demo.md`, settings such as `name`, `model` and `tools` sit in the frontmatter and become the configuration, while everything written under the frontmatter becomes the system prompt. The command that sends these two parts, and then writes the resulting agent ID and version to `claude-lock.json`, is the `ant` CLI's `ant apply`.

```sh
ant apply .          # shows the plan, creates both once you approve, records their IDs in claude-lock.json
```

Here "both" means the agent and its self-hosted environment.